# Design note: sorting the security questions of a stdio MCP server

A team building a Model Context Protocol (MCP) server that runs locally over the stdio transport sorted its open security questions by whether the MCP Security Interest Group (Security IG) would take them.

**Secrets and isolation: in scope.** The MCP HTTP authorization specification does not apply to stdio or other non-HTTP transports. The Security IG covers what it terms transport-adjacent security for them, namely secrets handling, process isolation and unauthenticated surface area. Wire security is a different matter. A question about TLS, mTLS or certificate handling goes to the Transports Working Group.

**Distribution: in scope.** Clients will execute the server's package locally, so its integrity is a supply-chain and provenance concern. The Security IG considers risks such as unsigned artifacts, unpinned dependencies and typosquatting, and how clients can check the thing they spawn.

**SDK weaknesses: shared with SDK maintainers.** The Security IG coordinates with them on SDK security advisories and on cross-SDK security defaults. Should the team find a vulnerability, file a private security advisory against an MCP repository and struggle to reach the right maintainer, the group provides a known point of contact.

**A lockdown guide for one host application: out of scope.** Step-by-step configuration for an individual host application or cloud platform counts as that product's documentation rather than protocol work.

**Unreleased business plans: out of scope.** The MCP Antitrust Policy keeps competitively sensitive or non-public business information out of the group's discussions, so the team omits it when describing its design.